HIPAA readiness, when enabled for a Claude Enterprise organization, changes what the Compliance API's local session endpoints provide. These endpoints cover sessions on users' machines, and in such an organization they return Cowork and Claude Code sessions only. Local sessions from other products are not returned. The session content that is captured is stored for 30 days.